# How Claude Code self-hosted runners register through the Agent Proxy

A Claude Code self-hosted runner is the process that sessions run on, and the self-hosted Agent Proxy sits between it and Anthropic. When a runner has the proxy's address, it registers through the proxy by default.

## Two kinds of token

Behind the proxy, the runner and its sessions hold tokens that work only through an Agent Proxy for their environment. The Anthropic tokens, meaning the runner and session tokens that the Anthropic API accepts directly, stay with the proxy. It keeps them in memory and puts them on requests to some API routes, model calls included. The separation is not total, because some tokens also work without the proxy.

## What an outage costs

A runner that registers this way depends on the proxy being up. While the proxy is down, the runner can't start and its API calls fail. An outage that outlasts the runner's lease goes further: the runner can be removed and then exits, which interrupts the sessions running on it. A session that resumes on another runner loses its unpushed work.

## The alternative: direct registration

A runner can instead register directly with Anthropic. In that mode, the registration and the runner's own calls to Anthropic skip the Agent Proxy. The sessions still send their traffic through the proxy, but the tokens they hold also work without it.

| | Through the proxy (default) | Direct |
| :- | :- | :- |
| Registration | Goes through the proxy | Skips the proxy |
| Session traffic | Goes through the proxy | Goes through the proxy |
| Session tokens | Work only through an Agent Proxy for the environment, with some exceptions | Also work without the proxy |